Transcripts of town council meetings pile up in one chat inside a local news assistant built on Claude Haiku 5.5. Its developer estimated costs from short trial chats and now needs figures for the big ones.

In Anthropic's October 2026 prompt caching test, Claude Haiku 5.5 requests held over 100,000 prompt tokens, so they were billed at the model's long context prices. On the Messages API with the 5-minute cache and a conversation of about 101,000 tokens, the prompt side of one request cost $0.063 USD for a system prompt edit, $0.052 USD for a top-level effort change, and $0.005 USD for a full cache read.

To stay near the read figure, the assistant should use a per-message effort change or a mid-conversation system message, both of which read every cached token. A system prompt edit also risks a 400 error when earlier thinking blocks are resent.